Two outcomes are available for a secret that Claude Code's sandboxed commands shouldn't see. If the command's outbound requests still need the secret, the command can be shown a placeholder while the sandbox proxy swaps in the real value on the way out; that is mode `mask`, accepted only from user settings, managed settings, or `--settings`. If the secret should simply be unavailable, a file's contents can be hidden or a variable stripped from the command's starting environment; that is mode `deny`. Both are values of `mode` on an entry in `sandbox.credentials`.